**I work in finance and can't code. Am I right that people in roles like mine at Ramp got something out of Claude Code too?**

You are, according to Anthropic's customer story on Ramp, the financial operations platform. Claude Code gave staff a natural language interface to company data, meaning they could work with it in ordinary words. The story says this let non-technical staff in sales, risk, accounting, finance and recruiting extract valuable insights directly from company data without specialized coding knowledge. Zack Field, Engineer at Ramp, described team members interacting with Ramp's Snowflake data warehouse "using natural language instead of writing complex queries."